Collections and contracts each have their own destination when Anthropic's Small Business plugin triages an inbox. If a customer writes back about an overdue invoice, the collection thread and the payment arrangement become the job of `invoice-chase`. If a contract, NDA, MSA, or agreement arrives as an attachment, flagging its non-standard terms and producing a redline falls to `contract-review`. The skill that recognizes both kinds of email and passes them along is inbox-manager.